**Researching YouTube and short-form video from Claude**

A creator who wants to research YouTube and short-form video, analyze performance, and make stronger content decisions can find a plugin for that work in the Claude plugin marketplace. Its listing says that live creator intelligence from vidIQ supports all three activities. The plugin carries the same name as that intelligence: vidIQ.